**The `aud` claim in an MCP JWT assertion**

The `aud` (audience) claim of a JWT assertion for the Model Context Protocol (MCP) OAuth Client Credentials extension contains the authorization server's issuer identifier, which is the `issuer` value from that server's metadata. The identifier must be the claim's only value. The token endpoint URL is not a valid audience: RFC 7523 permitted it, but RFC 10070 disallows it.